**Federation, profile and OS directory variables withheld by Claude Code v2.1.223 or later**

Workload Identity Federation variables such as `ANTHROPIC_FEDERATION_RULE_ID` and `ANTHROPIC_IDENTITY_TOKEN`, the profile and configuration-directory selectors `ANTHROPIC_PROFILE` and `ANTHROPIC_CONFIG_DIR`, and the operating-system directory variables `HOME`, `XDG_CONFIG_HOME`, `APPDATA` and `USERPROFILE` form one withheld category in Claude Code v2.1.223 or later. When they appear in the cached `env` block of server-managed settings (a Claude for Teams and Claude for Enterprise feature), Claude Code does not apply them until the server confirms the payload for the session.